**Runbook: a Claude Managed Agents job that nobody watches**

A script starts a Claude Managed Agents session overnight and checks on it with curl. Its requests carry a `HEADERS` array with `Content-Type: application/json`, `x-api-key`, `anthropic-version: 2026-10-21` and the beta header `anthropic-beta: managed-agents-2026-04-01`. The script follows these rules.

1. **Fetch events by polling.** Call `GET https://api.anthropic.com/v1/sessions/$SESSION_ID/events` instead of holding a stream open. The list is paginated, so continue with the `page` parameter, as in `?page=page_abc123`.

2. **Inspect `stop_reason` on `session.status_idle`.** The value is an object such as `{"type":"end_turn"}`. Do not record the job as complete on `requires_action`. The agent still has work left, and the session needs either a tool confirmation or a custom tool result from the script.

3. **Find any paused call.** Look through `agent.tool_use`, `agent.mcp_tool_use` and `agent.custom_tool_use` events for `"evaluated_permission": "ask"`. Such a call waits until it is answered. The `always_ask` permission policy produces it, and so does the `auto` policy when it reaches no determination, so an agent configured with `auto` can still pause.

4. **Answer it with `deny`.** The `result` field accepts `allow` or `deny`, and the choice belongs to a person or to a rule that the developer wrote. An unattended run answers `deny`. A script must never answer `allow` to every paused call. Copy the paused event's `id` into `tool_use_id`:

```bash
curl -X POST https://api.anthropic.com/v1/sessions/$SESSION_ID/events \
  "${HEADERS[@]}" \
  -d '{
    "events": [
      {
        "type": "user.tool_confirmation",
        "tool_use_id": "sevt_abc123",
        "result": "deny"
      }
    ]
  }'
```